**Seeing which policy helper a Claude Code session uses**

A selected policy helper's configured `path` reaches the telemetry backend without any opt-in: Claude Code exports it as `managed_settings.helper.path` even with `OTEL_LOG_MANAGED_SETTINGS` unset. Whether a helper was selected at all shows in `managed_settings.helper.entry`, which reads `"policyHelper"` if so and is missing otherwise. Whether the helper's own output is currently acting as the managed settings shows in `managed_settings.helper.applied`, as `"output"` for yes and `"none"` for no. All three belong to the `claude_code.managed_settings_resolved` OpenTelemetry event, which needs Claude Code v2.1.274 or later.